**Q: I've always treated `enumNames` as ordinary JSON Schema in my MCP elicitation schemas. A colleague says there's a proposal against it. What's going on?**

Your colleague is right, and `enumNames` is a non-standard property. SEP-1330, titled "Elicitation Enum Schema Improvements," is a Model Context Protocol (MCP) proposal to deprecate `enumNames` in favor of patterns that comply with JSON Schema 2020-12.

That description comes from SEP-1613 (created 2025-10-06), the proposal that made 2020-12 the default dialect for embedded MCP schemas, including the elicitation `requestedSchema` field. SEP-1613 said that setting this default directly enabled the SEP-1330 work. It described the deprecation as proposed, and it is a historical record, so look at the current MCP specification and changelog to see what applies now.